**The 31-day window and the 23:59:59 rule**

Thirty-one days is the longest range that the Claude API's legacy Get Cost Over Time report accepts (Claude Enterprise plan, `read:analytics` key). The end instant itself is excluded, so an end of midnight on April 1 covers all of March. Boundary timestamps in a minute's final second, 23:59:59 for example, are treated as the beginning of the following minute, and this holds for both start and end. Leaving the end out makes it the earlier of the current time and 31 days after `starting_at`. The optional parameter that sets it is `ending_at`.

```
GET /v1/organizations/analytics/cost_report?starting_at=2026-03-01T00:00:00Z&ending_at=2026-04-01T00:00:00Z
```